A TypeScript interface at a design-tools startup declares `size_bytes` and `md5` as required on every Claude project attachment, and its parser throws on the first Markdown brief it meets.

Anthropic's example response for the Compliance API's List project attachments endpoint (Claude Enterprise only) shows why. The uploaded PDF carries both fields, while the plain-text document has just five keys:

```json
[
  {
    "id": "claude_file_01UaT9wBcDfGhJkLmNpQrSv7",
    "created_at": "2026-04-10T08:09:10Z",
    "filename": "dashboard_mockup_v1.pdf",
    "mime_type": "application/pdf",
    "size_bytes": 482133,
    "md5": "56367e4d2705cc9c025ad07424e944f0",
    "type": "project_file"
  },
  {
    "id": "claude_proj_doc_01YnT8sBcWvUtXzQpMkRfDgH",
    "created_at": "2026-04-10T08:09:11Z",
    "filename": "requirements.md",
    "mime_type": "text/plain",
    "type": "project_doc"
  }
]
```

In this example, `dashboard_mockup_v1.pdf` is a `project_file` with a size and checksum, and `requirements.md` is a `project_doc` with neither. Modeling the entries as two shapes selected by `type` lets the parser accept both, instead of demanding fields that the document entry lacks.